Enterprise Admin Console management of Claude Code, for Claude Desktop third-party (3P) organizations, needs network access from both the developer's terminal and browser.

- Terminal: `api.anthropic.com`, `platform.claude.com`, and the organization's OpenTelemetry collector if one is set.
- Browser: `claude.com`, `claude.ai`, `assets-proxy.anthropic.com`, `platform.claude.com`, `captcha.claudeusercontent.com`, `hcaptcha.com`, `*.hcaptcha.com`, and `challenges.cloudflare.com`.
- Browser, when the organization uses single sign-on: also `api.workos.com`, `auth.workos.com`, and `sso.claude.com`.

The host `platform.claude.com` appears in both the terminal list and the browser list.